New hires at a regional parks agency are being turned away when they try Claude for the first time. None of them has an account yet, and Luis, the tenant administrator for the agency's Claude for Government deployment, wants to know what is missing.

He opens **Settings > Readiness** in the tenant admin portal and finds **Add a routing rule** unfinished. This check means that until at least one routing rule points at an active organization, people who don't yet have an account are turned away.

Luis can clear it himself under **Routing rules** by adding a rule that points at an active organization. The order matters in one case: if the tenant has no active organization, the tenant administrator first creates one on the **Organizations** page and then adds the rule.